**Q: I'm a bit nervous about letting a tool loose on our UI5 codebase. If one step of the UI5 Modernization plugin goes wrong, can I undo it? And how will I know what it couldn't fix?**

The workflow provides for both. In the UI5 Modernization plugin, which modernizes SAPUI5 and OpenUI5 applications in five phases, each phase commits separately for easy rollback. The changes therefore arrive as separate commits per phase rather than as one large commit for the whole upgrade. At the end, a final report documents any issues that require manual attention, which tells you what is left for your team to handle. Before starting, note that the plugin requires a clean git working directory and a UI5 project with `ui5.yaml`.